**Q: What does a rule actually look like after Claude compiles my English sentence in the Cookbook content moderation notebook?**

Each one is a JSON object. In the Claude Cookbook guide "Content policy enforcement with Claude", rules added from a plain-English sentence have the keys `id`, `policy_ref` (set to `"custom"`), `policy_text`, `action` (`"flag"` or `"block"`), `uses_llm_fields`, `scope` and `when`. Conditions name a field, an operator and a value, and `"not"` can wrap one to negate it:

```json
{
  "id": "custom_signup_bonus_over_1000_review",
  "policy_ref": "custom",
  "policy_text": "Sign-up bonus offers greater than $1000 must be flagged for review.",
  "action": "flag",
  "uses_llm_fields": true,
  "scope": {"not": {"field": "state", "op": "eq", "value": "NJ"}},
  "when": {"field": "signup_bonus_over_1000", "op": "eq", "value": true}
}
```

Here `scope` decides where the rule applies, and `when` decides whether it fires. The rule is synthetic and is not compliance guidance.